`find-misconceptions`, part of the Oak National Academy plugin for Claude, surfaces the pupil misconceptions that Oak has documented for a topic. Each misconception comes paired with two things: the point where it surfaces in the teaching sequence, and a concrete teacher response. Its marketplace description says to use it for questions such as what pupils get wrong.